**Two steps to put a Rust program on a cloud platform with Claude**

A team that reaches Claude through a cloud provider makes two changes in its Rust project. First, it enables support for that provider at the Cargo level, since the Claude API Rust SDK handles each supported platform through a separate feature. Second, it constructs the client written for that provider. For Amazon Bedrock, the first step is:

```bash
cargo add anthropic --features bedrock
```

The second step draws on `anthropic::platforms`, the module under which each supported platform's own client lives.